At ten in the morning, Sam's manager drops a customer call onto his calendar for two that afternoon. He has no time for back-and-forth questions or a long report, only for the essentials he can read between other calls.

The weekly-prep-brief skill in the partner-built Common Room plugin, in Anthropic's knowledge-work-plugins repository, has a same-day meeting rule in its briefing guide. Claude is told to skip confirmation and produce a compressed version of the prep. That version has three parts: a company snapshot, the top signals, and 1-2 talking points. The guide also has Claude mark it as "[Quick Prep]". For Sam, Claude goes straight to the short prep without stopping to confirm first, and the label shows that he is reading the compressed version.